**`claude.project.name`**

`claude.project.name` carries a project's name in the OpenTelemetry export of Claude Desktop on third-party (3P). It complements `claude.project.id` (Claude Desktop 20.12914.0 or later), an ID that says nothing about the project. The name arrives in only two cases:

- For projects that you publish with `managedProjects`, chats and tasks always carry the name that you gave the project. Code sessions carry only the ID.
- For projects that users create, the name comes only if `otlpContentCapture` includes `userPrompts`.